**Staging has a place and a deadline**

Staging is the act of putting a session's own files into a Claude Managed Agents (beta) self-hosted sandbox. The place is the working directory. The deadline is the first tool run: the files have to be there before any tool runs. Because Anthropic doesn't mount files or GitHub repositories into self-hosted sandboxes, meeting both conditions falls to the developer's code, which learns what to stage from the session's `metadata`.